**Code review: empty values in Claude Code activities**

This plain Python function summarizes activities, already parsed into dictionaries, from the Compliance API endpoint `GET /v1/compliance/activities`.

```python
def summarize(a):
    if a["type"] == "ccr_agent_slack_binding_deleted":
        return f"unassigned from {a['slack_channel_id']}"
    if a["type"] == "ccr_agent_updated":
        if not a.get("default_source_urls"):
            return "all repositories removed"
        if not a.get("slack_alias"):
            return "alias unchanged"
```

**Comment 1.** A `ccr_agent_slack_binding_deleted` activity means a Claude Code agent's Slack assignment was removed. If that assignment covered a whole workspace, `slack_channel_id` is empty and the message names nothing. Fall back to `slack_team_id`.

**Comment 2.** `default_source_urls` is filled only when the update changed the agent's default repositories, so a display name change would be misreported as a removal. Require "default_source_urls" in `updated_fields` and an `omitted_source_url_count` of 0.

**Comment 3.** The URL list may be partial. It holds at most 100 entries, and `default_source_urls_truncated` flags that more were granted. The URLs contain only scheme, host and path, without credentials or query parameters.

**Comment 4.** `slack_alias` is the agent's Slack trigger word after the update and is present only when the update changed it. An empty string is a real change: the agent now responds to bare "@Claude" mentions.

```python
def summarize(a):
    if a.get("type") == "ccr_agent_slack_binding_deleted":
        return f"unassigned from {a['slack_channel_id'] or a['slack_team_id']}"
    notes = []
    if a.get("type") == "ccr_agent_updated":
        if "default_source_urls" in (a.get("updated_fields") or []):
            urls = a.get("default_source_urls") or []
            if not urls and a["omitted_source_url_count"] == 0:
                notes.append("all repositories removed")
            if a["default_source_urls_truncated"]:
                notes.append("more repositories than listed")
        if a.get("slack_alias") == "":
            notes.append("responds to bare @Claude")
    return "; ".join(notes)
```